**Finished work that sits unnoticed**

A newsroom research bot crawls old editions in the background while Claude keeps making quick byline lookups. The crawl finishes early, yet its output is delivered only when Claude finally asks to pause, because that is the one place the code looks.

Anthropic's Python example of an async tool loop on the Messages API looks on every response that has tool calls. The hold limit (how long it leaves a `wait` call unanswered) is 0 unless all calls are `wait`, but the check for finished background calls still runs. Late results, meaning final results of calls that earlier got a running result, join the same `user` message, placed after the first results for the new calls:

```python
late_results = take_finished(limit)  # also runs when limit is 0
# first_results: one result for each call in this response
add_response(response.content)
add_results([*first_results, *late_results])
```

The crawl's output then travels with the next byline answer.